**I heard enterprise deployment of Claude Code means Amazon Bedrock or Vertex AI and nothing else. Is that right?**

That list is missing one. The enterprise deployment overview for Claude Code covers three platforms: Amazon Bedrock, Vertex AI and Microsoft Foundry. An organization working with Microsoft Foundry is therefore covered along with those on the other two. The Claude Academy AI-native SDLC playbook points platform teams to this overview as one step in its approximate rollout order, after Managed MCP. The step following it is enterprise network configuration, which the playbook lists as a separate resource.